Elena supports a kiosk app at a conference venue. Its setup code asks Zoom for a feature object and uses it on the very next line, and she wants to know whether that is safe.

It is missing a check. The Zoom plugin's Windows Meeting SDK guide (anthropics/knowledge-work-plugins) says a controller, the object returned by `meetingService->Get[Feature]Controller()`, should be checked for `nullptr` because it might not be available. After that comes registration with `controller->SetEvent(new YourListener())`, and then calls to controller methods. The guide's audio example follows that order:

```cpp
IMeetingAudioController* audioCtrl = meetingService->GetMeetingAudioController();
if (!audioCtrl) {
    std::cerr << "Failed to get audio controller" << std::endl;
    return;
}
audioCtrl->SetEvent(new AudioEventListener());
SDKError err = audioCtrl->JoinVoip();
```

Elena can apply the same sequence to any Zoom Windows Meeting SDK feature: get, check, register, use.